**Q: Not sure which URL belongs in `refresh.token_endpoint` for my Managed Agents OAuth credential. I figured I'd guess now and edit it later.**

Editing later isn't possible, so get it right at creation. In Claude Managed Agents (beta), `refresh.token_endpoint` on an `mcp_oauth` vault credential (the type for MCP servers using OAuth 2.0) can't be changed after the credential is created.

The correct value is the token endpoint of the OAuth flow that issued your refresh token. Anthropic sends every refresh request to that URL when it renews an expired access token for you. A Slack credential for `https://mcp.slack.com/mcp`, for instance, might use `https://slack.com/api/oauth.v2.user.access`, provided that endpoint belongs to the flow that issued its refresh token. Confirm where your refresh token came from before creating the credential.